**Timeline: how Anthropic built CLUE with Claude Code**

CLUE (Claude Looks Up Evidence) is a detection and response platform made by Anthropic's Detection Platform Engineering team, led by Jackie Bow. The stages below follow Anthropic's account.

**Before CLUE.** The team named three things that wore analysts down: triage that could consume hours before anyone knew whether a threat was real, correlating evidence by hand across disconnected systems, and switching constantly among query languages and interfaces. Roughly one in three alerts turned out to be a false positive, and lower-confidence signals went unexamined because there was no time for them.

**The first day.** Working with Claude Code, the team had a proof of concept running in a day.

**The first week.** Design documentation, development steps and implementation were finished within a week. The speed let the team build the system in addition to its day-to-day work.

**During the build.** "So much of what we built was us talking to Claude Code," Bow recalled. "It was both a design partner and collaborator." Her perception shifted when she asked Claude Code to add a button to the CLUE interface. She expected a slog through JavaScript frameworks and CSS debugging, but Claude Code implemented the feature immediately, and better than she would have.

**Over several months.** The team built CLUE into a platform that does not add another dashboard to the stack. It offers a natural language interface powered by Claude, connected directly to Anthropic's internal systems through tool use.

**After deployment.** Anthropic reported that with CLUE Triage, the component that gives alerts a first pass before an analyst sees them, the false positive rate dropped to 7%. Every incoming alert is now enriched with context, and batch processing handles thousands of signals that would previously have been noise in a dashboard.